**Q: Our agent reads web pages via tools, and we steer it with `<system-reminder>` text in user turns. Would system-role messages get us better cache hits?**

Cache behavior won't change. In the Claude API, a `<system-reminder>` block (operator text embedded in a user turn) and a mid-conversation `{"role": "system", "content": "..."}` message in `messages[]` have the same prompt caching profile.

The gain is protection against prompt injection. Text inside user or tool content can be forged by anything that writes to user-visible input, so a fetched page could imitate your reminder. The `role: "system"` message is an operator channel that cannot be spoofed, which makes it the safer replacement.

Switch where the model and platform allow it. Claude Opus 5.5 and Claude Sonnet 5.6 are among the supported models, with no beta header, while Claude Sonnet 5 is not.